**My Claude API call came back as an error, so I have no message object. Where's the request ID now? We have services in several languages.**

It's on the SDK error itself. When the Claude API sends an error response, the error that the Anthropic SDK gives you holds the request ID, the unique identifier that you quote to support. The name follows each language's conventions:

| SDK language | Name on the error |
| --- | --- |
| Python | `request_id` |
| Ruby | `request_id` |
| TypeScript | `requestID` |
| C# | `RequestID` |
| Go | `RequestID` |
| Java | `requestId()` |
| PHP | `getRequestID()` |
| Rust | `request_id()` |

Watch the capitalization: TypeScript ends in `ID`, while Java ends in `Id`. These names are for error responses. For a request that succeeds, read the ID from the response instead.